**Using an AI tool while contributing to MCP**

A contributor who had help from an AI tool while preparing work for the Model Context Protocol (MCP) project, such as a specification fix or an SDK pull request, must make that help known. The wording is "any," so it sets no minimum amount of help. The ground rule at work is the requirement to disclose AI assistance.